A C# report for a chain of driving schools lists the "Theory quiz" project many times over, always with the same ID and the same region label. The developer suspects a paging bug.

The request itself is the likelier explanation. In the Usage and Cost Analytics API's reports by project and project tag (beta header `analytics-usage-cost-2026-08-24`), two settings multiply a project's rows. `time_bucket_width` gives each period its own row; the field is `TimeBucketWidth` in C# and Go and `timeBucketWidth` in Java and PHP. Grouping by another dimension gives each combination its own row.

Rows that match on project ID and tag value are therefore expected, and each covers a different period or combination. Display the period or the extra dimension as a column, or sum the rows. Matching IDs with different tag values have another cause: the value was set, changed, or removed during the range.